# Decision guide: picking a scene in the Theme examples plugin

The Theme examples plugin, found at `plugins/theme-examples` in Anthropic's `claude-plugins-official` GitHub repository under the Apache License 2.0, offers twenty animated scenes for the background of the Claude Code desktop window. Among them are paper gardens, a night reef, a departure board, a koi pond, a starfield in braille dots, pen-plotter tides, halftone sunrises and a lagoon seen from above. A scene is chosen per project or per session. Four questions narrow the choice.

**Do you want to preview or only read names?** `/custom-theme` brings up a card of all themes with a preview button, while `/custom-theme list` names the twenty. In both, themes sit under the kind of window each is made for.

**Is your window light or dark?** Each theme targets one kind, and the answer to applying a theme also says which. Eight themes come in both kinds and name their twin. Whether the window follows the theme's kind is the app's decision and varies by version. If your window keeps your own setting, choose a theme made for that setting, or change it under Settings, General, Appearance.

**Do you work with the keyboard alone?** Escape will not put the card away. Use its close button or choose a theme on it, and expect that closing it does not send focus back to the prompt field.

**Do you want a still picture?** A system request for reduced motion makes every scene rest in a composed picture and keeps fireworks bursts hidden. Where the app draws without GPU acceleration, it stops the motion as well. The effect of the app's own Motion setting depends on the app's version, because the mod reads none of the app's settings.